A chat, project or published artifact can be gone even though the Claude Compliance API Activity Feed shows no deletion for it. This happens when your organization's retention policy removes the content: the feed writes no `claude_published_artifact_deleted`, `claude_project_deleted` or `claude_chat_deleted` entry. To see when an admin edited that policy, look for `claude_organization_settings_updated` activities containing an update to `data_retention_periods`.